Silence after tagging Claude in a Slack channel, even though Claude was already invited, has a specific next step. Find the person who manages Claude Tag for that channel and request that they switch Claude on for it. Once that is done, try the tag a second time. Claude Tag is the feature that adds Claude to a Slack workspace as a member.